**The bucket policy of an Enterprise Frontier Safeguards S3 bucket**

Enterprise Frontier Safeguards (EFS) on Claude Platform can keep retained data in an Amazon S3 bucket that a customer holds. Anthropic's CloudFormation template creates that bucket and attaches a policy through a resource called `RetentionBucketPolicy`. The policy has five statements: four denials and one grant.

`NobodyHardDeletesSlabVersions` denies `s3:DeleteObjectVersion` to every principal under `slab/` and `safeguards-data/slab/`. No request can permanently remove a version in those folders, although the lifecycle rules still remove versions. Emptying the bucket requires taking this statement out first.

`OnlyThisStacksAnthropicRoles` and `NoAnthropicRoleUnderAPath` work as a pair. They deny `s3:*` to IAM roles named `anthropic-efs-*`, and spare only roles that are in the bucket's own AWS account, have no path, and match `anthropic-efs-${RoleDigest}-*`. `RoleDigest` is the 20-character parameter that makes a stack's role names its own.

`RequireTls` denies every S3 action on the bucket and on its objects when `aws:SecureTransport` is `"false"`, so every request has to travel over TLS.

`S3DeliversInventoryReports` is the single Allow. It lets the service principal `s3.amazonaws.com` call `s3:PutObject` under `inventory/` and `safeguards-data/inventory/`, provided that the source account is the bucket's account, the source ARN is the bucket, and `s3:x-amz-acl` equals `bucket-owner-full-control`.

The resource carries `DeletionPolicy: RetainExceptOnCreate` and `UpdateReplacePolicy: Retain`. Deleting the stack therefore leaves the policy on the bucket.